To see a user's Claude cost over time instead of as one total, a Claude Enterprise organization can ask for a separate row for each time interval in which the user had usage. Every such row carries its own `starting_at` and `ending_at` and uses up part of the page's `limit`. The request must then include `ending_at`, and the finest setting, `1m`, caps the range at 24 hours. On the legacy `GET /v1/organizations/analytics/user_cost_report`, this is the `bucket_width` parameter, with values `1d`, `1h` and `1m`.